After a catalog update, a support engineer named Hana hears that the `deploy-tools` plugin no longer loads in Claude Code. Users see:

```text
Plugin deploy-tools has conflicting manifests: both plugin.json and marketplace entry specify components
```

The cause is in the plugin's entry in `marketplace.json`, the file that defines the marketplace. The entry sets `strict: false`, the plugin has its own `.claude-plugin/plugin.json`, and the entry also declares at least one component field: `commands`, `agents`, `skills`, `hooks`, `outputStyles`, or `themes`. Claude Code treats that combination as a conflict.

Hana has two fixes. She can remove every component field from the entry, and then `plugin.json` is the manifest, just as with `strict: true`. Or she can return to the default `strict: true`, where the entry's component fields are appended, except that `hooks` matchers replace the manifest's per event.